An API error or tool exception says nothing about the quality of a Claude app's answers, and the affected case still needs to be run again. An eval runner that recorded such a failure as an ordinary score row would cause two problems: the model would be blamed for a harness fault, and resume logic, which skips any case-and-repetition pair `(case, rep)` already present, would never retry it. The `/claude-api build-eval` workflow therefore keeps unscorable attempts out of `results.jsonl` entirely and logs them in `errors.jsonl`.